Claude Tag had two Slack changes in the Claude Code 2.1.282 changelog. Newly connected Slack workspaces follow the current default model rather than keeping whichever model was the default at the time they were connected. The bordered cards that Claude uses in Slack replies for plans, tables and details render wide by default instead of at a narrow width.